A nightly job written by Farid, a site reliability engineer, pushes configuration changes to every workspace his team owns. One morning it fails on a single ID with HTTP status 400. A coworker mentions that she retired that one the day before.

The beta Environments API of the Claude platform returns the error code `environment_archived` with HTTP status 400 in this case. The code means that the environment is archived, so it cannot be updated. The rejected call was the job's update request:

```
POST /v1/environments/{environment_id}
```

The cause is the environment's archived state, so resending the same request does not address it. Farid changes the job to recognise `error_code: "environment_archived"` and skip that ID, which lets the remaining environments receive their updates.